**Test plan: expected rejections from the Claude Messages API on `2026-10-21`**

*Goal.* Confirm that a team's request-building code and error handling match the stricter validation that Claude API version `2026-10-21` introduced for the Messages API.

*Setup.* Tests written against raw HTTP must include the mandatory version header, `anthropic-version: 2026-10-21`. Tests that go through Anthropic's client SDK leave the header alone, because the SDK supplies it.

*Negative cases.* Each request below should come back with a 400 error.

| Case | What the request contains | Expected |
|---|---|---|
| 1 | `temperature` | 400 |
| 2 | `top_p` | 400 |
| 3 | `top_k` | 400 |
| 4 | a `document` block placed directly in an `assistant` message | 400 |
| 5 | a `user` message holding a `text` block whose `citations` array has entries | 400 |
| 6 | the same cited `text` block, nested in a `search_result` block in a `user` message | 400 |

*Notes for the tester.*

Cases 1 to 3 are split because a single one of those parameters is enough to trigger the error. Running them against several Claude models should give identical results: version `2026-10-21` removed all three parameters for every model, with no carve-out.

Case 6 guards against a likely oversight. A cleanup function that inspects only the top-level blocks of a `user` message would pass case 5 and miss case 6, yet the citations rule reached inside `search_result` blocks too.

*Exit criterion.* A scan of requests produced by the application finds none of the six patterns.